**Security groups in the Claude apps gateway AWS example**

`claude-gateway-alb`, `claude-gateway-svc`, and `claude-gateway-db` are the three security groups created by the AWS example deployment of Claude apps gateway, the private HTTPS endpoint through which developers' Claude Code sessions reach Claude models. They form a chain. The first admits your corporate network CIDR to the load balancer on TCP 443, the second admits the load balancer to the gateway on TCP 8080, and the third admits the gateway to Postgres on TCP 5432. No other inbound traffic is allowed. This deployment is a working example for customer-managed infrastructure, not a supported production setup.